Two actions, and no others, need an advisor's yes while Claude prepares a client review document: a report run on a portfolio system that is report-only, and the save of a portfolio into the connected analytics platform. Without that yes, no save takes place. This short list of agreements belongs to `/pre-meeting`, the meeting preparation skill in Anthropic's Claude for Financial Advisors plugin, where the two systems are numbered data sources 2 and 8 respectively.